A school IT administrator, Hannah, uses a chatbot that books classrooms through a helper program. The helper starts offering a projector-booking action partway through a session, yet the chatbot never uses it.

Her chatbot follows the Model Context Protocol (MCP) "Build an MCP client" tutorial for TypeScript (TypeScript MCP SDK 2.0.0 or higher), and the helper is an MCP server whose actions are called tools. The tutorial's client asks for the tool list exactly once, immediately after connecting inside `connectToServer`, and it does not follow later changes:

```typescript
await this.mcp.connect(this.transport);

// The tools are listed once, here; this client doesn't follow later changes.
const toolsResult = await this.mcp.listTools();
```

The result is stored in `this.tools` and sent with every request to `claude-haiku-5-5`. The projector tool appeared after that snapshot was taken, so it is missing from the requests. A fresh run of the client connects again and lists the tools again.